# Reference: Claude Code Subagent Transcripts

A subagent transcript is the stored record of one subagent's conversation. Claude Code keeps these records apart from the main conversation's history.

## Location and naming

Transcripts are grouped by project and by session, and each file carries the agent ID in its name:

```text
~/.claude/projects/{project}/{sessionId}/subagents/agent-{agentId}.jsonl
```

Listing the `subagents/` directory is therefore one way to find the IDs of a session's subagents. The other way is to ask Claude for the ID of the agent that you want to reference.

## Lifetime

| Event | Effect on subagent transcripts |
|---|---|
| The main conversation compacts | None, because the transcripts are separate files |
| Claude Code restarts | They persist within their session |
| The retention period passes | Claude Code deletes them automatically |

**Compaction.** When the main conversation is compacted to free context, each subagent's file stays as it was.

**Restarts.** Closing Claude Code does not end a subagent's usefulness. Resume the same session, and you can ask Claude to resume a subagent from it. The session matters, since persistence is tied to the session in which the subagent ran.

**Cleanup.** The `cleanupPeriodDays` setting defines how long transcripts are retained, and its default is 30 days. After that period Claude Code removes them according to its retention sweep rules. A developer who intends to return to a long investigation should plan around this window, since the files are not kept indefinitely.